Kwame leads a team that maintains a Model Context Protocol (MCP) SDK. His issue tracker ranks urgency with words like "urgent", "soonish" and "someday", and he has been stamping one of them on every incoming ticket, even vague ones that nobody could act on yet.

The MCP SDK tier rules require SDK repositories to use four priority labels instead:

- `P0`: critical, meaning core functionality failures or high-severity security
- `P1`: a significant bug affecting many users
- `P2`: moderate issues and valuable feature requests
- `P3`: nice-to-haves and rare edge cases

A priority label goes on an issue only if the issue is actionable. Kwame switches to these four names and leaves priority off any ticket that is not yet actionable.